A start that the server turns down is still reported to the client in Claude Managed Agents (beta), even when no dynamic workflow run came into being. The report uses the same event as an error inside an existing run, `workflow_run.error`. Checking `workflow_run_id` for `null` reveals that no run was created. The details are in `error`, an object with a `type` and a `message`, and those two fields mirror the `result.error` object of a run that ended in an error.